`claude-opus-4-5-migration` was a plugin for Claude Code, Anthropic's agentic coding tool for the terminal. According to the plugins README in the `anthropics/claude-code` GitHub repository, the plugin has been retired. The notice appears in the README's opening paragraph, which also explains that Anthropic's plugins are developed in the claude-plugins-official repository.